The elapsed-time clock shown to Claude through the Claude API goes into the conversation as a new message, appended after the newest user message. Where the model accepts a mid-conversation system message, use that form for the clock. Never deliver the time by rewriting `system`. The clock supports a cost and speed tradeoff in which Claude is told that time matters and is shown how much has elapsed, for workloads where wall-clock time counts.